Every morning a scheduled task summarizes open issues for Jorge's support team, and he set it up on a Sonnet model in Claude Code on the web. His organization has since turned that particular model off, and he wants to know what the task will run on now.

The Claude Code 2.1.352 changelog describes a change for exactly this situation: scheduled tasks in Claude Code on the web whose model the organization has turned off. Its example matches Jorge's case. A Sonnet task now usually runs on the newest Sonnet that the organization allows, instead of switching to Opus as it did before.

The word "usually" is part of the statement, so staying on Sonnet is the typical outcome rather than a guarantee. Jorge can expect his summary to run on the newest allowed Sonnet in most cases.